Jasmine Obi administers development tools for her company and has been asked whether the team can use SonarSource's SonarQube plugin with Claude given what they already run. The answer has two levels. The plugin itself requires a SonarQube instance, and any of three kinds will do: SonarQube Server, SonarQube Cloud or SonarQube Community Build. One feature has a stricter requirement. Agentic Analysis, which runs SonarQube analysis automatically after each file edit, needs SonarQube Cloud, and those features must be enabled in the organization's admin settings. So if her team hosts SonarQube Server or uses Community Build, they meet the basic prerequisite but not the one for Agentic Analysis. If they are on SonarQube Cloud, Jasmine still has to turn the features on in admin settings.